Memory for Claude Managed Agents has two milestones in the history of Anthropic's Ruby SDK. The feature first appeared on 2026-04-23, when version 1.36.0 added it in public beta. The second milestone came on 2026-07-02, when version 1.55.0 of the Ruby SDK added a beta header for agent memory with the value `agent-memory-2026-07-22`.